**Q: I'm new to the Claude API and keep seeing "fast mode" mentioned. I assumed it was a budget option that saves money. Is that right?**

No, it costs more. Anthropic describes fast mode as a research preview that generates output much faster at premium pricing, so the higher price is what pays for the speed. It also works as a setting on a request to a supported model: the request names the model and sets `speed: "fast"`. According to Anthropic's changelog entry of May 12, 2026, which was labeled Beta, fast mode ran on Claude Opus 4.7 as of that date, on the same terms as on Claude Opus 4.6, and access was by waitlist.